**`/review` and `/security-review` compared**

Two of the example Claude Code slash commands in the plugin-dev plugin's command-development skill (repository anthropics/claude-plugins-official) ask Claude to inspect code. They differ in their frontmatter, the YAML block between `---` lines that precedes the Markdown prompt, and in what they look for.

| | `/review` | `/security-review` |
|---|---|---|
| File | `.claude/commands/review.md` | `.claude/commands/security-review.md` |
| `description` | Review code for quality and issues | Review code for security vulnerabilities |
| `allowed-tools` | `Read, Bash(git:*)` | `Read, Grep` |
| `model` | not set | `sonnet` |
| `argument-hint` | not set | not set |

Those four fields are the ones that the skill's examples use. The `allowed-tools` value is a comma-separated list in which plain names such as `Read` and `Grep` stand alone, while Bash is scoped to one command by a pattern such as `Bash(git:*)`. The security command lists no Bash pattern at all.

In scope, `/review` is the broader of the two. It covers code quality, potential issues (logic errors, unhandled edge cases, performance) and best practices (design patterns, error handling, documentation). `/security-review` looks for SQL injection, cross-site scripting, authentication and authorization issues, insecure data handling and hardcoded secrets. It also checks input validation, output encoding, secure defaults, safe error messages, and logging that holds no sensitive data.

The requested output differs as well. `/review` asks for specific feedback with file and line references. `/security-review` sets four items for each issue: the file and line number, a severity of Critical, High, Medium or Low, a description of the vulnerability, and a recommended fix. Issues are to be prioritized by severity.